**Q: Just confirming: with the Claude for Financial Advisors plugin, nothing gets written to my CRM until I sign off, correct?**

Correct, that is the rule Anthropic's README for the plugin sets. The advisor must explicitly approve any action that writes back to an external system, and the README gives CRM updates and client drafts as examples. Every write to a client system pauses for advisor approval. One caveat from the same README: the skills and agents are instructions rather than code, and advisor approval before a write is among the guardrails "enforced by the model following them, not by the runtime."